**Response specification (supplier-quote-request skill)**

The response specification is a mandated format that suppliers must follow when they return bids to a quote request. It is the subject of `bid-comparability.md`, a reference file of the supplier-quote-request skill in the Claude for Manufacturing plugin. That reference ranks it above everything else in a quote request package, calling it "The highest-leverage line in the whole package", and adds that it is the line most often left out.